A helper agent that finished its task and went quiet is still reachable, and still counted, in a Claude Managed Agents (beta) session. Until you archive its thread, the delegating agent may send it follow-ups, and the thread takes one of the 25 child-thread places that a session can fill at a time. Neither advisor threads nor the threads of a workflow run (a background program running many agents) use up those places. The listable, streamable thread in question is the session thread of a subagent.